Dana owns a Claude Team plan for a logistics company, and her developers keep their plugins in a private GitHub repository. She expects to upload a fresh ZIP file after every change.

A GitHub-synced plugin marketplace removes that chore. A marketplace is how owners of Team and Enterprise plans distribute curated plugins to their organization, and it requires both Cowork and Skills to be enabled. When Dana connects the repository, the first sync starts automatically. The GitHub creation flow includes a "Sync automatically" option, which is on unless she switches it off there. With it on, a sync runs when a pull request is merged into the branch that the marketplace follows, or when someone pushes to that branch directly.

If Dana wants an update at a moment of her choosing, she can click "Re-sync" on the marketplace. That manual trigger is always available.